**We file in the UK, Canada and Switzerland as well as the US. Am I right that Rhizome AI has those regulators in its main datasets?**

Yes. Rhizome AI's Claude Marketplace listing places the UK MHRA, Health Canada and Swissmedic in its main datasets, alongside the TGA and Germany's BfArM/PEI. For this group of authorities, Rhizome says it covers approvals, assessment reports, guidance, regulations and clinical trials. One Canadian item is handled differently: Health Canada's clinical study reports (PRCI) are listed among the 50+ additional databases that Enterprise accounts can search, so they are separate from the Health Canada material in the main group.